**Worked example: moving a cited summary to another Claude model**

A developer has a job that summarizes meeting notes with Claude's citations feature, which returns the passages that support each claim. The job runs on `claude-opus-5-6`, and the developer wants to try `claude-haiku-5-5`.

**Step 1: check model support.** Every model supports citations through the Messages API, so both qualify. In this Anthropic Python SDK request to the Claude API, the `model` value is the part that changes:

```python
client = anthropic.Anthropic()

response = client.messages.create(
    model="claude-haiku-5-5",
    max_tokens=1024,
    messages=[
        {
            "role": "user",
            "content": [
                {
                    "type": "document",
                    "source": {
                        "type": "content",
                        "content": [
                            {"type": "text", "text": "Launch moves to spring."},
                            {"type": "text", "text": "Design review is weekly."},
                        ],
                    },
                    "title": "Meeting Notes",
                    "citations": {"enabled": True},
                },
                {"type": "text", "text": "Summarize this document."},
            ],
        }
    ],
)
```

The document uses the custom content form, in which each text block is one chunk, the smallest unit that can be cited.

**Step 2: check the endpoint.** The request remains a Messages API call, and the endpoint that applies to citations is `/v1/messages`.

**Step 3: note the data handling status.** Two statuses are attached to citations on that endpoint. For HIPAA readiness, the feature is eligible. For zero data retention (ZDR), it is also eligible, with one qualification: restrictions apply to the models that Anthropic classes as Covered Models. That qualification depends on the model, so availability on all models does not imply that ZDR is unrestricted on all of them.